# Worked Example: Tracing a Bug with Claude Code

A developer's date-formatting tests have started to fail, and she gives Claude Code this request:

```text
The date formatting tests are failing. Trace the bug through the code and tell me what is causing it.
```

Claude Code is an AI agent, which is software that acts on its environment to complete a defined goal and is driven by a large language model running in a real-time loop. Here the goal is finding the cause of the failure, and the session could unfold as follows.

**Reading the code.** Claude Code can read and understand a codebase, so it follows the bug from the failing tests through the project's code that they exercise. The same ability would let her ask for an explanation of how the date feature works.

**Running a command.** Claude Code runs the tests in the terminal. It can also execute a build script or install packages. The output matters because Claude Code uses it to decide what to do next. In this case the error message points at a call into a third-party library.

**Looking something up.** To check how that library expects to be called, Claude Code searches the web. It can do this whenever it needs documentation or the latest API references.

**Checking the result.** Claude Code reports a cause and proposes a fix, and the developer reads the proposal before accepting it. She does so because Claude Code can make mistakes: it might misunderstand her intent, introduce a new bug, or over-engineer a solution. She notices that the proposal adds a general-purpose helper that the project does not need, and she asks for a smaller change.